**Scope of Claude vision: interpreting and analyzing only**

Claude vision, offered on every Claude model through the Messages API and Claude Managed Agents, covers one direction of image work: looking at a picture and making sense of it. Claude Opus 5.6, for instance, can interpret a chart or analyze a photo supplied in an `image` content block. The capability ends there. Claude has no ability to generate, produce or create a picture, and it cannot edit or manipulate a picture that it has been given.